**Comparisons inside the competitive-analysis skill: what differs, what is accepted, what is rejected**

The competitive-analysis skill in Anthropic's anthropics/financial-services repository guides Claude in building competitive landscape decks. Many of its rules can be read as pairs.

**Add-in and chat.** The skill asks Claude to identify its environment before starting.

| | PowerPoint add-in | Chat |
|---|---|---|
| Where slides go | Directly into the deck that is open live | Into a generated `.pptx` file, or one the user uploaded |
| Mechanics | Differ from chat | Differ from the add-in |
| Workflow | Same | Same |

**Accepted and rejected practice.** These rules hold in both environments.

| Element | Accepted | Rejected |
|---|---|---|
| Slide title | An insight: "Scale leaders pulling away from niche players" | A label: "Competitive Analysis" |
| Signpost | "Margin below 40%" | "margins decline" |
| Rating | "●●● $160B" | "●●●" alone |
| Chart | A real chart object | A text table dressed up as a chart |
| Legend | Inside the chart boundary | Floating over the plot area |
| Pie percentages | On the slices | Only in the legend |
| More than 6 series | Multiple charts or a table | One chart |
| Fiscal periods | Same fiscal year, with exceptions flagged ("FY24" vs "H1 2024") | Mixed periods with no flag |
| Metric definitions | The same across competitors | Varying by competitor |
| International figures | Converted to USD, with exchange rate and date noted | Left unconverted |

**Pie and line or bar charts.** Legend position depends on the chart type. A pie with up to 6 slices takes its legend on the right side, while a line or bar chart with up to 4 series takes its legend at the bottom.